**My streaming handler assumes tool input trickles in gradually, like it's being typed. With strict tools I sometimes get everything in one go. Is that a bug?**

That's expected behavior. When you stream a Claude API response that uses strict tools (`strict: true`, which holds inputs to your JSON Schema), the input can be delivered in either of two ways. It may come complete at the moment the call ends, or it may come parameter by parameter. Your client needs to cope with both patterns. The timing of the block follows from this: the `tool_use` block begins once its first input is ready. Avoid logic or UI that requires several input updates per call, since a call may deliver its input just once.